**Habit from tutorials: I tear everything down once a test passes. Should I remove our Claude Enterprise MCP tunnel now that the Docker Compose verification succeeded?**

Leave it in place. Removing a Claude Enterprise MCP tunnel is a cleanup step that you take only when your organization doesn't need the tunnel anymore. It isn't part of finishing setup or of verification.

A passing test, meaning a `request completed` line with status `200` or `202` in the log of `mcp-proxy` (the tunnel stack's proxy), shows that the tunnel works. Each custom connector that an Owner added for your MCP servers has the tunnel domain in its URL. Keep the tunnel for as long as your organization needs it, and remove it after that.